**Q: Can I make Claude stop using its notes about me for a while without losing them? I'm on my company's third-party (3P) setup of Claude Desktop.**

You can pause memory. In Claude Desktop on 3P, where sessions run on your device, go to **Settings > Your Claude** and turn off the **Use memory in sessions** toggle. Your existing memory files, the Markdown notes that Claude writes about your preferences, project context, and corrections, are kept, but Claude doesn't read or update them.

In Claude Desktop 7.37095.0 or later there is one more step: the app asks how to turn off memory, and you select **Pause memory**. Take care not to choose **Reset memory** there, because that option deletes the notes.